# Decision guide: which Mobile app restriction option fits?

Mobile app restriction is an organization setting on Claude's Team and Enterprise plans that governs use of a work account in Claude Mobile apps and in phone and tablet browsers. Owners, Primary Owners, and users in custom roles with Owner access choose the option.

**Everyone may use Claude on mobile.** Choose No restriction. Claude for iOS, Claude for Android, Claude for Intune, and mobile browsers all work.

**Mobile use should go through Claude for Intune.** Choose Block unmanaged apps, which blocks Claude for iOS, Claude for Android, and mobile browsers while Claude for Intune keeps working. Check three things beforehand:

- Claude for Intune is available for iOS on Enterprise plans and must be set up first. Without it, this option leaves users with no mobile app.
- Users can still sign in to Claude for Intune through their browser.
- Links to Claude that open in a browser from Claude for Intune are blocked.

**No mobile use at all.** Choose Block all mobile apps, which blocks all four. Both block options also stop Claude Duet's mobile apps, which are handled like Claude for iOS and Android.

**Only some people should be restricted.** Restricting by role requires an Enterprise plan.

**Desktop access is the concern.** This setting won't help, because it leaves Claude Desktop and Claude in a computer's browser alone.

**Workarounds must be prevented.** The setting is a policy control for official Claude apps and mobile browsers. It isn't designed to stop a modified app, a custom client, or a browser that hides what it is. Pair it with SSO, device management, and IP allowlisting (public beta, Enterprise plans) for stronger controls.